# Permission prompts in Claude Code print mode

Print mode is the non-interactive way to run Claude Code. The `--print` flag, usually written `-p`, prints the response without opening interactive mode, and `--output-format` selects whether that output is `text`, `json` or `stream-json`.

```bash
claude -p "query" --output-format json
```

A print-mode run can still reach an action that needs permission, so something has to answer the prompt. The `--permission-prompts` flag decides who does. Its default value, `host`, routes prompts to the Agent SDK host or to the tool given in `--permission-prompt-tool`. Its other value, `none`, is for runs in which nobody can answer; Claude Code then denies the prompts.

```bash
claude -p --permission-prompts none "query"
```

The tool route delegates the decision to an MCP (Model Context Protocol) tool. `--permission-prompt-tool` expects the tool's full name in the form `mcp__<server>__<tool>`, and the tool must belong to an MCP server that the run loads:

```bash
claude -p --mcp-config ./mcp.json --permission-prompt-tool mcp__permissions__approve "query"
```

Claude Code holds the first turn until that tool's server connects. The wait is bounded by the `MCP_TIMEOUT` startup timeout, which defaults to 30 seconds.

The prompt tool's authority has one limit. When the call in question is to an MCP tool marked as requiring user interaction, the prompt tool cannot approve it: an `allow` result is converted by Claude Code into a deny. That restriction requires Claude Code v2.1.199 or later.